A tabletop-wargame rules explainer has a solo developer with no opinion about which model should answer declined questions. She does want to know what she gives up by not choosing.

With server-side fallback (beta header `server-side-fallback-2026-07-01` on the Claude API), she can send:

```json
"fallbacks": "default"
```

The category of the safety classifier's refusal then selects the fallback model. Anthropic sets this routing for each model and can change it, so her code shouldn't assume a fixed backup. The routing goes one level deep: when the selected model declines as well, its refusal is the response that her app receives.

She also gives up control of settings. Default routing has no entry on which to place values such as `thinking` or `max_tokens`. Once she wants to tune the fallback model, she replaces `"default"` with a list that names models.